# Design note: keeping a skill under application control in the TypeScript Agent SDK

**Goal.** Our agent, built on the Claude Agent SDK for TypeScript, has three skills, each a `SKILL.md` file under `.claude/skills/`. Claude should choose `pdf` and `docx` on its own. The third, `security-check`, should run when the application asks for it.

**Decision.** We pass a `skills` list that holds only the first two names. Once a list is passed, Claude can invoke a skill only if its name appears there. The application starts the scan by sending `/security-check`, because dispatch with `/<name>` works for skills that the list doesn't include.

```typescript
import { query } from "@anthropic-ai/claude-agent-sdk";

for await (const message of query({
  prompt: "/security-check",
  options: {
    settingSources: ["user", "project"],
    skills: ["pdf", "docx"],
    maxTurns: 10
  }
})) {
  if (message.type === "result" && message.subtype === "success") {
    console.log(message.result);
  }
}
```

**Varying the skill per run.** Skills in Claude Code and in Agent SDK sessions offer two mechanisms, both written inside the skill file:

* Argument substitution passes values in. The placeholders `$ARGUMENTS`, `$0` and `$1` are available, along with named arguments and the `${CLAUDE_*}` variables.
* Dynamic context comes from `` !`command` `` lines, which are executed before the skill content reaches Claude.

**Maintenance consequence.** A newly added skill is discovered from disk, but Claude can't invoke it until someone adds its name to the list. If a teammate reports that Claude is not using a new skill, the `skills` list in this call is the first thing to inspect.